**Pointing my coordinator at a new version of one agent. Can I send only that agent's entry? And do I have to bother with versions for the rest?**

Send all of them, with their versions. In Claude Managed Agents on Amazon Bedrock (beta), an update to a coordinator (the multiagent type that lists other agents) replaces its agent list, so the request has to carry the whole list, not only the entry you're changing.

The `version` field (`Version` in C# and Go) matters just as much. An entry sent without one moves to that agent's latest version, which could upgrade agents you meant to leave alone. Change the version on the one agent you updated, and keep the existing `version` on every other entry.